**Colleagues keep tweaking Claude Tag settings in Slack and claude.ai on channels I manage with Terraform. What happens to their edits, and can I block them?**

Your next apply reverts them, for five settings: `enabled`, `instructions`, `model`, `environment_id`, and `guest_policy`. If your configuration declares the setting, the Anthropic Terraform provider restores the declared value. If it leaves the setting out, the provider clears it.

To prevent most of those edits in the first place, ask an organization owner to turn on Claude Tag read-only mode. It stops most changes made outside Terraform, though not every one, and it doesn't block the provider, so your applies keep working. All of this concerns the Claude Tag API, which is in beta and available only to Claude Enterprise organizations.